**I'm new to Claude Managed Agents and have a hand-written agent loop. What do I do first to port it?**

Take three steps in order. First, create an environment that has the networking and runtimes your agent needs. Second, carry your system prompt and tool selection into an agent definition. Third, swap your loop for a session whose events you stream. In Python, with `agent` and `environment` already created:

```python
session = client.beta.sessions.create(
    agent={"type": "agent", "id": agent.id, "version": agent.version},
    environment_id=environment.id,
)

with client.beta.sessions.events.stream(session.id) as stream:
    ...
```

Over HTTP, the two calls are `POST /v1/sessions` and `GET /v1/sessions/{session_id}/events/stream`. Claude Managed Agents is in beta, with the beta header `managed-agents-2026-04-01`.